**Why two input token counts differ in a Claude Code span**

A `claude_code.llm_request` span from Claude Code v2.1.331 or later can show two different input figures for one request that used the prompt cache. The smaller excludes cached tokens, which the beta trace reports under `cache_read_tokens` and `cache_creation_tokens`; that figure is `input_tokens`. The larger folds in cache reads and writes and is `gen_ai.usage.input_tokens`. It belongs to a group that needs v2.1.331 or later, together with `gen_ai.usage.output_tokens`, `gen_ai.usage.cache_read.input_tokens`, and `gen_ai.usage.cache_write.input_tokens`.